**Q: Could we just bake `--force` into our sync script? Paused deployments keep blocking `ant apply`.**

Keep it out of the script. From version 2.18.0, Anthropic's `ant apply` refuses a Claude Managed Agents deployment that was paused or unpaused since its last apply. This includes a pause nobody asked for, when the server pauses the deployment after a failed run. Getting that apply through does take `--force`.

The flag calls for a check every time: the owner of the resources confirms that nobody made other changes to them, and `--force` is added once they say go ahead. A permanent `--force` would skip that check. A coding agent running the command for someone follows the same rule and never adds the flag on its own.